A law office's receptionist wants the line buttons on her desk phone in a different order, and the firm's IT support specialist would like to rearrange them through the Zoom Phone API. The relevant tag is Device Line Keys, which has two operations, both on the same path with the device's ID in it.

```
GET   /phone/devices/{deviceId}/line_keys   listDeviceLineKeySetting
PATCH /phone/devices/{deviceId}/line_keys   batchUpdateDeviceLineKeySetting
```

GET returns the device's line keys information, which lets the specialist see the current arrangement. PATCH performs a batch update of device line key positions. The tag contains no POST or DELETE operation. These two endpoints are listed in `skills/rest-api/references/phone.md`, the Phone inventory in the partner-built Zoom plugin from Anthropic's knowledge-work-plugins repository, with `https://api.zoom.us/v2` as the base URL.